**Q: Internal tools only for now, maybe a promptable product later. We have Legacy ZDR and an Anthropic account team. What do we need for Claude Opus 5.6?**

For internal tools, you need one thing: your account team's confirmation that you're eligible to use Claude Opus 5.6 under Legacy ZDR (legacy zero data retention). After they confirm, you can use the model under that arrangement for your own internal use and for non-promptable offerings without signing additional terms.

The later product is different. Before a promptable offering uses Claude Opus 5.6 under Legacy ZDR, you must accept the Platform Zero Data Retention terms, unless terms you already signed cover the model. If you run a platform offering Claude to your own customers or use a cloud provider, those cases take precedence over this one.